"Give Claude the right job" is one of four best practices from the team at Kepler, the startup behind Kepler Finance, published by Anthropic on April 30, 2026. It assigns work by type. Retrieval belongs to a query engine, and computation belongs to a formula engine. Claude should be asked to interpret, decompose or reason. Kepler's own system follows this split, with deterministic execution environments that Claude can invoke for operations that must be provably correct, such as computing a ratio.